Before his colleagues add anything to Claude, Tomasz, an IT administrator at a regional accounting practice, wants to know whether anyone has confirmed who built it. A coworker has asked for a plugin that helps with connecting AI tools to remote servers.

The plugin is MCP Connections - Automations.app, a set of 12 MCP connection skills made by Automations.app. Its page in the Claude marketplace shows a "Developer tier" field, and the value there is Verified. The marketplace explains the label this way: "Verified plugins come from developers whose identity Anthropic has verified."

So Tomasz can record that Anthropic has verified the identity of the developer behind this plugin. The statement is about who the developer is. For more detail on the tier, the same field on the listing carries a "Learn more" link.